**400 `thread_unsupported_request` with cache breakpoints**

*My continue request on a Claude message thread has only two breakpoints in `messages`. Why would it be over a limit?*

Any request with the `thread` field (message threads beta, `message-threads-2026-08-12`) may carry up to 4 `cache_control` breakpoints, and exceeding that yields a 400 with code `thread_unsupported_request`. The count includes more than the messages you just sent:

- A top-level `cache_control` uses one slot.
- Breakpoints on the `system` and `tools` of the create request, the one that started the thread, are counted again on each continue request.
- Breakpoints on previously stored messages are not counted.

Suppose the create request had one breakpoint on `system` and one on `tools`, and you send a top-level `cache_control`. That leaves one slot, so two message breakpoints bring the total to five. Drop one of them.